**Quick check: if my credentials work for `anthropic_beta_tunnel`, they work for tunnel certificates in Terraform too?**

Yes. For the `anthropic_beta_tunnel_certificate` resource in the Anthropic Terraform provider, the API accepts the same credentials and the same organizations as it does for the `anthropic_beta_tunnel` resource. The certificate resource represents a CA certificate attached to a tunnel, and it follows the tunnel resource's rules on who may call the API. A credential and organization accepted for managing the tunnel are accepted for managing its CA certificates as well.